Kofi has cloned Zoom's example projects and installed the required tools, and now he wants to turn one project into a program. The Zoom plugin's samples reference gives five steps for building a Zoom Video SDK Windows sample. He starts by opening the sample's solution file, the one ending in `.sln`. Next he sets the platform to x64, and then he sets the configuration to Release. The fourth step is to build the solution, which has the shortcut Ctrl+Shift+B. One step remains after compilation: the SDK DLLs must be copied to the output directory. Kofi takes the DLL files from his Zoom Video SDK download and places them there, which completes the sequence.